Microsoft Purview sensitivity label support in Anthropic's Compliance API is in beta for Claude Enterprise organizations. It reports the classifications, such as Confidential, that uploaded files had at upload, and there is nothing to turn on. Availability is not universal within Claude Enterprise, though: some organizations don't get labels. Two examples are organizations on a HIPAA-ready Enterprise plan and organizations with zero data retention.